Turning on a Zoom webhook subscription should not be treated as an API call made at runtime for each request, unless Zoom offers a product-specific admin API for that exact surface. The subscription to Zoom events is set up at the Marketplace app level, and what the developer writes in app code is the receiver for the webhooks. This division comes from the orchestration guide for meetings, webhooks and OAuth refresh in the partner-built Zoom plugin for Claude.